# Code review: a first draft of Claude Code JSON for the Enterprise Admin Console

An administrator submitted this draft for the JSON on the Enterprise Admin Console's **Claude Code** page:

```json
{
  "permissions": {
    "allow": ["Bash"],
    "disableBypassPermissionsMode": "allow",
    "disableAutoMode": "disable",
    "blockReadsOutsideWorkingDirectories": true
  },
  "deniedModels": 5,
  "disableWorkflows": false,
  "env": { "CLAUDE_CODE_ENABLE_TELEMETRY": "1" }
}
```

**`permissions.allow`.** Delete it. The JSON uses the format of `managed-settings.json`, yet Claude Code honors only a fixed list of keys from it. `permissions.allow` is ignored, as are `permissions.defaultMode`, `model`, `forceLoginOrgUUID`, `requiredMinimumVersion`, and `cleanupPeriodDays`. Rule lists do work under `permissions.deny` and `permissions.ask`.

**`disableBypassPermissionsMode`.** The recognized value is `"disable"`. Claude Code can't read `"allow"`, and for most unreadable switches or groups it falls back to the strictest value. Here, bypass permissions mode stays blocked for every developer until someone fixes the line.

**`disableAutoMode` and `blockReadsOutsideWorkingDirectories`.** Both are correct: `"disable"` and `true` are the values Claude Code applies.

**`deniedModels`.** This key needs a list of models. A deny setting given something other than a list, such as `5`, denies nothing, so this mistake fails open rather than closed. To cap effort as well, `maxEffortLevel` accepts an effort level.

**`disableWorkflows: false`.** A switch set to loosen a limit is ignored, so this line does nothing.

**`CLAUDE_CODE_ENABLE_TELEMETRY`.** Setting it to `1` won't start OpenTelemetry export. This variable and the `OTEL_LOG_` variables count only as `0` or `false`, which turn OpenTelemetry or part of its logging off. Export is enabled by filling in **OTLP endpoint** on the console's **Telemetry & updates** page.